Field reports from farm equipment technicians get condensed by a service deployed twice: once on Google Cloud for one region and once on Amazon Bedrock for another. Both copies were written for Claude Haiku 3.5, which is retired on Amazon Bedrock and on Claude Models on Google Cloud (Google managed). The developer keeps one config file per deployment and wonders whether both can receive the same new value.

Model IDs are chosen per platform. On Claude Models on Google Cloud (Google managed), the Claude Haiku 3.5 ID with the `@` sign gives way to the Claude Haiku 5.5 ID:

```text
claude-3-5-haiku@20241022  ->  claude-haiku-5-5
```

For the Amazon Bedrock deployment, the developer looks up the Claude Haiku 5.5 model ID listed for Amazon Bedrock and uses that one. Both deployments also need the remaining Claude Haiku 5.5 migration changes to requests, tools and prompts.